To spot tampering in an AI agent's stored memory and quarantine entries that came from untrusted sources, an organization has to know whether the content was changed and where it came from. Cryptographic hashes answer the first question by revealing unauthorized modification. Source attribution answers the second by tracking the origin of every memory element. Applying these checks to persisted context before it is used is what Anthropic's guide "Zero Trust for AI Agents" terms context integrity validation.